**Asking Claude for push notification help in plain words**

A developer with a delivery problem can ask "Why isn't my Android push delivering?", and one who wants proof can say "Send me a test notification and confirm it arrived". Other suggested requests are "Upload my APNs .p8 key to OneSignal", "Add push notifications to my Expo app" and "Set up OneSignal in this app". Claude chooses the fitting skill from the description, once the developer has installed the OneSignal plugin for Claude Code.